**We're putting on a small event and need people to sign up, then tell us afterwards how it went. I assumed the Tally plugin for Claude is meant for that kind of thing. Is that correct?**

Yes, both jobs match what the plugin is presented for. The Tally plugin's listing in the Claude marketplace names four kinds of form that it suits: surveys, feedback forms, applications and registrations. An event sign-up is a registration, and asking attendees how the event went is a feedback form or a survey. For either one, the listing says that you describe the form in plain English and the app generates the questions.